**Getting 404s and 403s while writing Claude Office add-in extension attributes with `az rest`. What do they mean?**

The two codes point at different problems. A 404 from Microsoft Graph means the UPN (user principal name) is wrong, so check the value that went into `https://graph.microsoft.com/v1.0/users/<upn>`, or the first column of `users.csv` in a bulk run. A 403 means your `az login` session lacks the `User.ReadWrite.All` permission. To fix that, re-consent or use an admin account. For comparison, a successful PATCH is silent and returns 204 with an empty body. This guidance comes from the `update-user-attrs` command of the `claude-for-msft-365-install` plugin in the anthropics/financial-services repository.